"Stateless" describes how the Claude Messages API works unless a request uses message threads (beta): earlier requests aren't remembered. The `messages` array in each request therefore holds the conversation from its first turn. In this Python SDK call to Claude Opus 5.6, the greeting and its reply travel along with the new question:

```python
import anthropic

message = anthropic.Anthropic().messages.create(
    model="claude-opus-5-6",
    max_tokens=1024,
    messages=[
        {"role": "user", "content": "Hello, Claude"},
        {"role": "assistant", "content": "Hello!"},
        {"role": "user", "content": "Can you describe LLMs to me?"},
    ],
)
print(message)
```